An independent alignment researcher has heard that Anthropic gives some safety researchers free credits for calling Claude. He has drafted a long message introducing himself but doesn't know where to send it.

The route is an application form, not a message. Anthropic's External Researcher Access Program, which provides free API credits for AI safety and alignment research that Anthropic considers high priority, takes applications at https://forms.gle/pZYC8f6qYqSKvRWn9. The form asks for details about the applicant's team and about the research topic, so the material in his draft belongs there.

Completing the form makes him a candidate who might qualify. It does not make approval certain, and Anthropic does not send individual responses to submissions that it doesn't approve.